Once a shopper has picked a product from recommendations in Claude and wants to pay, checkout can happen instantly through Shop.app. That route is described in the Claude marketplace listing for Shop, a shopping plugin for Claude. The listing adds its own claim that every purchase made this way gives direct support to the brands the shopper loves.